Tim B., Principal AI Technical Specialist at HubSpot, summed up the situation before Claude Cowork this way: "the content wasn't hard, the infrastructure was." Speaking in Anthropic's Q&A with HubSpot leaders, Tim B. explained that building something polished and gated for non-technical writers at HubSpot meant filing requests, learning new tools, or producing something that looked DIY. Cowork is Anthropic's product that lets Claude work with local files and complete tasks autonomously.